The clock skew window in Workload Identity Federation on Claude Platform gives a JWT's `exp` (expiry) claim 30 seconds of leeway. Once `exp` lies further in the past than that, the token exchange returns `401 authentication_error`. Two things deserve a check: whether the identity provider is projecting a fresh token, and whether the Anthropic SDK is rereading the token file.